A 2L drafting a memo for her legal writing class finds a well-phrased quotation from a court in the study notes she made with an AI tool, and she is about to copy it across with its citation.

The default template of the case-brief skill in the law-student plugin of anthropics/claude-for-legal ends with a citation check that applies here. It warns that the case cite, quoted language and any supporting authority were generated by an AI model and have not been verified, and it states that "AI-generated citations are sometimes fabricated or misquoted." Before relying on them in a brief, memo, outline entry or exam answer, she is told to look them up on Westlaw, CourtListener or her school's research tool.